A procurement specialist files a help desk ticket asking IT to move his old contract-review chats from the retired browser version of Claude into his new desktop app. The technician looks for a way to do it on his behalf.

The tool for this is the Claude for Government Web import, and it is run by the user. Each person copies their own conversations and projects from Claude for Government Web into Claude Desktop. The technician's useful role is to confirm that the specialist's Claude Desktop is up to date, since that comes before the import, and then have him start it. The import covers his conversations and projects; roles and administrative settings from the web app aren't copied.